A production assistant is handed a 15-page Word report on a carmaker's quarter, full of charts and links, and asked whether it looks ready. Opening every link would take too long. The "5-Minute Final Review" in the earnings-analysis skill, from Anthropic's anthropics/financial-services repository, uses sampling for this. It spot-checks 3-4 figures or tables to see that each has a source with a clickable hyperlink, and it tests 3-4 hyperlinks with Ctrl+Click to see that they work. Charts get a full count: all 8-12 should be embedded, numbered and captioned. Length is checked too, and the report should run 8-12 pages, "not 6, not 15". The assistant's report fails on length regardless of how the links perform.